**Q: A colleague insists every one of our customers has to pass the eligibility check before we can give them EFS. Our offering is non-promptable and runs on Claude Platform. Is she right?**

She is describing the rule for promptable offerings, which can serve only eligible end customers (your own customers) with Enterprise Frontier Safeguards (EFS). Your case is different. On Claude Platform, a non-promptable offering can serve all of its end customers with EFS. The only ones who must be eligible are those who store their own safety data and review their own Safety Cases. If you later run the non-promptable offering on a cloud platform, including Claude Platform on AWS, ask your account team which requirements apply there before creating any user profiles.